**Troubleshooting: errors and missing previews on a Managed Agents stream**

Claude Managed Agents offers event deltas in beta: with the `event_deltas[]` query parameter, a stream previews agent output through `event_start` and `event_delta` events. Three symptoms and their causes follow.

**The stream URL returns 404.** Either the path or one of the IDs is wrong, or the request was sent with no managed-agents beta header whatsoever. Thread endpoints sit behind the beta gate, so to a request without the header they simply do not exist. The required value is `managed-agents-2026-04-01`, and it is needed whichever model the agent uses, because event deltas are in beta on all of them. When checking the path, remember that a thread stream ends in `/threads/{thread_id}/stream`. There is no `/threads/{thread_id}/events/stream`.

**The request returns 400 and mentions `event_deltas`.** Look at the values you passed. The parameter takes `agent.message` and `agent.thinking` and rejects everything else. A request with more than 100 values also gets a 400.

**The stream works, buffered events arrive, but no preview events do.** Two explanations are possible. The connection you are reading may not have opted in: `event_deltas[]` is set per connection rather than per session, so enabling it on one stream does nothing for another. Alternatively, the turn never touched the thread you are streaming. To see which thread did the work, list them:

```
GET /v1/sessions/{session_id}/threads
```

Once you have the right thread ID, open that thread's own stream with the parameter attached:

```
GET /v1/sessions/{session_id}/threads/{thread_id}/stream?event_deltas%5B%5D=agent.message
```